Replacing the output of any tool, not just an MCP tool, became possible for Claude Code hooks in version 2.1.121. The ability had been MCP-only up to that release, which removed the restriction. It applies to hooks of the PostToolUse type, and the replacement is supplied through `hookSpecificOutput.updatedToolOutput`.